**Estimating effort for self-hosted sandboxes through our Google Cloud project. Is it just install and run?**

Budget for development time. Claude Managed Agents self-hosted sandboxes (beta) are available on Claude Models on Google Cloud (Anthropic managed), but the pre-built workers aren't. The workers in the `ant` CLI and in the Python, TypeScript, and Go SDKs don't support this offering. You implement your own worker, which calls the Environments Work endpoints directly and holds the IAM permissions for environments.

Check your agent's design for a second limit. Memory stores (beta) aren't supported in self-hosted sandboxes on this offering. Any session that needs a memory store has to run in a cloud environment instead.